**Glossary for tag-based reporting in Claude Enterprise**

**Chat and session tags.** Labels on work outside claude.ai projects, specifically chats and sessions in Claude Code and Cowork. The Usage and Cost Analytics API can report usage and cost by tag over projects, chats, and sessions together. This is a beta capability for eligible Claude Enterprise organizations.

**`analytics-usage-cost-2026-08-24`.** The beta header for these reports.

**Tag key.** The name of a tag, for example `cost_code`. A tag key is one of three prerequisites carried over from reports by project tag, the other two being access and an Analytics API key. Reports with chat and session tags also require a tag that members can add to chats and sessions. They do not require any tagged projects.

**Tag value.** The entry recorded under a key, such as `CC-4410`. Usage that occurs in a project counts toward the project's value. Usage that occurs outside a project counts toward the value on the chat or session where it happened.

**`tags.claude_apps[...]`.** The `group_by` value that makes a cost report include chat and session tags as well as project tags. The brackets take the organization's own tag key, as in `tags.claude_apps[cost_code]`, while `claude_apps` is fixed text. This grouping has limits, and they should be checked before the range changes or another dimension is added.

**`claude_project_id`.** A dimension that can be added next to the tag grouping. It answers how much of each value's cost comes from projects: for a given value, add up the rows that have a project ID.